On her first week with a video script product, a junior developer named Hana notices that one user submission, "Python functions", led to two requests to Claude in the logs. She suspects an accidental duplicate.

The two requests are intended, because the product uses a routing workflow: input is categorized first and then handled by a prompt specialized for its category. The example runs this way:

1. The application asks Claude to categorize the video topic "Python functions".
2. Claude replies "Educational", the likely category for this topic.
3. The server sends Claude the educational prompt with Python functions as the topic.
4. Claude replies with the script.

The second request therefore carries: "Develop a clear, engaging script about Python functions that transforms complex information into digestible insights using relatable examples and thought-provoking questions."